Being unable to disable the Compliance API is a matter to raise with Anthropic. Normally an organization switches the API off with the **Compliance API** toggle that it used during setup. Where that isn't possible, there are two places to take the question: the Anthropic account team that works with the organization, or Anthropic support, reachable at https://support.claude.com.